On how to write evals, Anthropic's "A guide to the anatomy of effective commerce agents" (September 2, 2026) recommends designing test cases with subject-matter experts who see failures firsthand, such as team members in Product, Legal, Merchant Ops, Customer Care, and Category Management. It says real failures make the best evals and that 50-100 cases per user flow is a good starting point. Production transcripts are named as a great stream of new cases, especially tricky ones, and coding agents as good at generating additional cases and adversarial variants.